Marisol runs a bakery, and her suppliers' paperwork reaches her as emails, links, paper left with deliveries and card charges. She wants to know which of these a bill-processing assistant can read most reliably.

The ap-processor skill in Anthropic's Small Business plugin (GitHub repository anthropics/knowledge-work-plugins) handles accounts payable, or AP, meaning the bills a business owes. Its intake and extraction reference lists six sources of documents, ranked by how clean the data arrives:

1. A mail AP label or folder (Gmail or Microsoft 365), or a `bills@` alias
2. A vendor portal notification email
3. An uploaded PDF
4. A phone photo of paper
5. A Ramp or Expensify feed
6. A vendor statement

Each carries its own warning, and several are not bills. A portal email is only a link, a card charge is already paid, and a statement is a reconciliation tool.